An astronomy club's membership portal treats any status other than 200 as a failure. Its server submits Claude login values before redirecting the browser, and the log marks each of those calls as failed even though the reply looks healthy.

The check is too narrow. A pushed authorization request to `https://auth.claude.com/v1/oauth/par`, part of the Sign in with Claude beta, succeeds with HTTP 201 and this JSON:

```json
{
  "request_uri": "urn:ietf:params:oauth:request_uri:EXAMPLE",
  "expires_in": 600
}
```

`request_uri` is a URN that stands in for the pushed values; the browser takes it to `https://auth.claude.com/oauth/authorize` together with the client ID. `expires_in` says that it is valid for 600 seconds. The portal should accept 201, read `request_uri`, and push a new request on each sign-in click. When the response is an error, it should not redirect the browser.